A researcher who wants to see a process unfold, such as cells closing a wound, can give Claude measurements that change over time or have Claude simulate the process. The next step is a plain request like "Animate how these cells close the wound," and what comes back is a Claude Science animation, explored in Claude on a computer. The request has to be made outside the new version of projects (beta), where animations are unavailable. Because the underlying data travels inside the file, the researcher should review it before sharing the chat or that one result.